**`login_notice`**

`login_notice` is an optional top-level key in the Claude apps gateway's `gateway.yaml`. Its value is a notice that developers see when they sign in. The text isn't restricted to people who have authenticated: anyone who can reach the gateway can read it, so write it with that audience in mind.

```yaml
login_notice: This gateway is for Example Corp staff. For access questions, email it-help@example.com.
```